**Q:** I'm pitching Claude Platform OAuth to my team for a launch, and someone asked what "Beta Service" really commits us to. Is it just a label?

**A:** It has concrete meaning. Anthropic offers Claude Platform OAuth as prerelease software, and two sets of terms cover it: your existing agreement with Anthropic (the Commercial Terms of Service are one example) and the Service Specific Terms. While the beta lasts, three things can change: the endpoints you call, the parameters you send, and the way the service behaves. Anthropic also warns that it might not be suitable for production use, so your team should weigh that warning before tying a launch to it.